Skill-creator's description tuning analyzes an Agent Skill's description against sample prompts and suggests edits so that the skill triggers when it should. Anthropic tried the feature on its own work, running it across its document-creation skills. The company reported in March 2026 that it saw improved triggering on 5 out of 6 public skills.